Verity by Codacy, a Claude marketplace plugin, includes six hooks, each of which runs at a particular moment. `PostCompact` runs after a conversation is compacted, and `PreToolUse` runs before a tool call. `SessionEnd` runs when a session ends, while `SessionStart` runs when one starts. `Stop` runs when Claude finishes responding, and `UserPromptSubmit` runs when a prompt is submitted.